`guest_id`, `guest_id_ads`, `guest_id_marketing` and `personalization_id` are Twitter targeted marketing cookies used with Anthropic's websites; they sit on twitter.com and last 348 days each. Twitter's `muc` and `muc_ads` sit on t.co and last 400 days each. Microsoft's `_uetsid` (1 day), `_uetvid` (390 days) and `_uetmsclkid` (90 days) apply to claude.ai and claude.com, while Microsoft's `MUID` applies to bing.com for 390 days. Marketing cookies are not necessary to deliver Anthropic's Services.